**Q: Could you show me a tight `match` block for one Okta app calling Claude? I'd rather copy a good one than guess.**

Two exact values do the narrowing in an Anthropic federation rule, the Workload Identity Federation (WIF) resource that decides which Okta tokens can be exchanged for Claude API access:

```json
"match": {
  "subject_prefix": "0oa1b2c3d4e5f6g7h8i9",
  "audience": "https://api.anthropic.com"
}
```

Replace `subject_prefix` with your own service app's full Client ID, and add no trailing `*`. Okta puts the Client ID in the token's `sub` claim for apps using `client_credentials`.

Set `audience` to the value configured on your Okta custom authorization server, which for the Claude API is `https://api.anthropic.com`. With that pin in place, Anthropic rejects tokens that were issued for a different audience.